**`Vary: x-api-key` and private caching under `/v1/compliance/transparency_log/`**

`Vary: x-api-key` is carried by responses from the Compliance API endpoints that serve the Access Transparency transparency log (beta), an organization's append-only, signed record of Access Transparency events. These responses also have a `Cache-Control` header that contains `private` in every case. The client that sent the request is the only party allowed to cache what comes back. A shared cache must not be placed in front of any endpoint under `/v1/compliance/transparency_log/`.